Language server protocol (LSP) integrations give Claude Code the navigation a developer has in an IDE, where an LSP powers "go to definition" and "find all references." With it, Claude gains symbol-level precision: it can follow a function call to its definition, trace references across files, and tell apart identically named functions in different languages. Lacking it, Claude pattern-matches on text and can land on the wrong symbol. Anthropic's May 14, 2026 article on large codebases calls LSP one of the highest-value investments for multi-language codebases.